A homebrewing logbook writes Claude API response values to a database with nullable columns. Its Go code stores NULL whenever a number equals 0, which also erases values that were truly zero.

Comparing with zero can't work, because response fields in the Anthropic Go SDK are ordinary value types, not pointers or wrappers. A missing number and a real 0 look alike on the field. The distinction lives in the struct's special `JSON` field, which holds metadata for each property. With an illustrative struct `res` that has an `Age` field:

```go
if res.JSON.Age.Valid() {
	save(res.Age) // the app's own helper
} else {
	saveNull()
}
```

`.Valid()` returns true only when the property was present, was not `null` and was unmarshaled successfully. When it returns false, `res.Age` is just its zero value.